**I read somewhere that Humach became 15-20% more efficient after adopting Claude. Is that figure right, and what produced it?**

That figure matches what the Claude customer case study on Humach reports: a 15-20% increase in operational efficiency for the customer experience provider. The study attributes the gain to optimized responses from Custom Language Models (CLMs), the part of Humach's mAI Pilot platform that processes and indexes client-specific content into tailored knowledge bases. Humach built the solution with Innovative Solutions, an AWS partner, using Claude in Amazon Bedrock.